Does a Claude Managed Agents client miss anything by ignoring live previews, the text fragments streamed while the model is still generating? It does not: the stream without them is complete and correct. Previews are best effort, and under load the server may stop sending fragments partway through a message, so accumulated preview text should never be treated as final. The record that counts is always the buffered `agent.message` event, emitted after the model request finishes.